The developer of a travel-itinerary assistant built on the Claude API worries that profiling her workload before a cost-reduction search will need its own large batch of eval runs. She has already run her current setup several times to learn how noisy the scores are.

Most of the profile is already paid for. The round-0 diagnostic, which precedes any spending on the grid of model tiers and effort levels, needs three signals. Two of them, output-token share and turns per task, come straight from the transcripts of those baseline repeats. Only the third, effort sensitivity, requires new runs: one or two cheap cells, each a single model-and-effort combination, run on her old model at an effort different from the baseline's. No new-generation model has to be called for this step.